**Choosing a skill for an offer, a termination or a worker engagement**

An offer letter or restrictive covenant that needs review and a jurisdiction check goes to `/employment-legal:hiring-review`. For a termination that should be screened for high-risk flags, the command is `/employment-legal:termination-review`. If a proposed worker engagement has to be classified and its misclassification gaps flagged, `/employment-legal:worker-classification` does that job. All three commands belong to Anthropic's Employment Counsel Plugin, `employment-legal`, in the GitHub repository anthropics/claude-for-legal.